**Q: What granular scopes cover the basic lifecycle of a Zoom Team Chat channel: make it, fetch it, edit it, delete it, and list a user's channels?**

A: The Chat Channels table in the granular OAuth scopes reference of the partner-built Zoom plugin for Claude (anthropics/knowledge-work-plugins) gives these:

- Create a channel: `team_chat:write:user_channel`
- Get a channel: `team_chat:read:channel`
- Update a channel: `team_chat:update:channel`
- Delete a channel: `team_chat:delete:channel`
- List a user's channels: `team_chat:read:list_user_channels`

Each has an `:admin` variant, such as `team_chat:write:user_channel:admin`. Creation uses `user_channel` in its name, while get, update and delete in this table use plain `channel`. A separate table, Chat Channels (Account-level), lists `user_channel` scopes for its own get, update and delete endpoints.